**The `jwks` parameter of Update Federation Issuer**

`jwks` is an optional body parameter of the Claude API's beta Update Federation Issuer endpoint (`POST /v1/organizations/federation_issuers/{federation_issuer_id}`). It sets the JWKS configuration, the signing-key settings of a federation issuer (a registered external OIDC identity provider). The value takes one of three shapes: `BetaJWKSDiscovery`, `BetaJWKSExplicitURL` or `BetaJWKSInline`. Although the endpoint performs a partial update, setting `jwks` replaces the entire JWKS configuration at once.